An admin who needs usage and cost data from Claude Enterprise can get it through the Analytics API, while audit logs come from the Compliance API. A spend report can be exported as a CSV file, and members can be allowed to see their own spend. Cost answers in natural language come from Analytics Chat. Together with the analytics dashboard, these make up the tools Anthropic groups under "Track and report" for Claude Enterprise.